Once `client.userProfiles.create(...)` has run in the Claude API TypeScript SDK, the caller holds a profile id. That id is what links the profile to a message request. It is passed as one more field of the object given to `client.messages.create`, next to `model`, `max_tokens` and `messages`. The field's name, written in snake case, is `user_profile_id`.

```typescript
// profileId: the id returned by the user profiles API
const response = await client.messages.create({
  model: "claude-opus-5-6",
  max_tokens: 16000,
  messages: [{ role: "user", content: "How do I read a JSON file?" }],
  user_profile_id: profileId,
});
```